The NightVision plugin, listed in the Claude plugin marketplace, brings NightVision's security scanning capabilities directly into the development workflow. NightVision itself is a DAST (Dynamic Application Security Testing) and API Discovery platform. With the plugin, users work through natural language to configure scans, triage findings, discover APIs and set up CI/CD integrations.